The Function Health connector links Claude to a member's account at Function, the lab testing service, and gives that member three capabilities. It shows an at-a-glance summary of lab results organized by category. It helps the member understand which health areas may need more attention. It also provides nutrition plans informed by the member's lab results. Claude Pro, Max, and Ultra users in the United States have access to the connector.